**Disadvantages of the Raw Data Pipe**

The Raw Data Pipe in the Zoom Video SDK for Windows gives an application raw YUV420 frames to render on its own, and the Zoom plugin's Windows Video SDK skill lists four drawbacks for it. It is CPU intensive, since YUV conversion can cause frame drops. Manual rendering may show tearing or artifacts. It is complex, with more code to maintain. Its performance is also slower than that of the Canvas API, the approach in which the SDK renders directly to the application's window.